**Decision Guide: Missing Data or an Unreliable Launch in Zoom Phone**

The file skills/phone/troubleshooting/common-issues.md belongs to the Zoom Plugin, a partner-built Claude plugin found in the GitHub repository anthropics/knowledge-work-plugins. It organizes Zoom Phone troubleshooting around five symptoms: a Smart Embed listener that gets no events, API calls failing with 401/403 although OAuth works, fields missing after migration, URI launch inconsistencies, and a call handling API patch that fails. The questions below cover the migration and URI launch symptoms.

**Did fields vanish after a migration?** If so, the guide has three questions to work through.

1. Does the code read only `call_logs` and `call_path`, which are the old fields?
2. Is the endpoint path still a legacy call log URL?
3. Can the webhook processor handle `call_element_id` fields?

**Does a link open the client only some of the time?** That is a URI launch inconsistency, and the guide's checks run as follows.

1. Confirm that the client is installed and that it is signed in.
2. Confirm the link's scheme, its prefix. The valid choices are `callto:`, `tel:`, `zoomphonecall://` and `zoomphonesms://`.
3. Confirm that the integration handles platform caveats.

**Is the failing device running Android?** Then the platform itself may explain the result. According to the guide, the docs state explicitly that system limitations leave Android without support for `zoomphonecall` and `tel`. A `tel:` link that fails on Android matches this caveat even when the client is installed and signed in.

**Is the symptom something else?** A silent Smart Embed listener, a 401/403 response or a failed call handling patch each has its own checklist in the same file.